**Plan mode in a Claude Code session started with bypass permissions**

Plan mode in Claude Code behaves differently depending on how the session began. When the session was started with bypass permissions, plan mode won't ask before most edits or commands. Claude Code makes this visible with a warning:

```text
Session was started with bypass permissions, so plan mode won't ask before most edits or commands
```

The warning says "most", not all, edits and commands, and it is tied to how the session was started.